Agent tokens in a Docker Compose deployment of self-hosted Claude Managed Agents are signed with a key stored in a directory, and each upgrade needs that directory in the new Compose location. Deployments using agent identity copy it there with `cp -a`, adding `sudo` when its owner is root, and then redo their `volumes:` change in the new release's `docker-compose.yml`. The directory to bring over is named `agent-identity`.